**Versioning on the Claude Compliance API**

The Compliance API is the set of endpoints under `/v1/compliance/*` that gives Claude Enterprise and Claude Console customers programmatic access to their organization's Activity Feed, with further data for Claude Enterprise organizations. Each request to it must name an API version in the `anthropic-version` header, and the value has to be one of the available versions. `2026-10-21` is one such value.

Two mistakes are possible with this header, and the API treats them differently. The first is a bad value. When the header is present but empty, or when it names a version that is not available, the result is uniform: every endpoint answers with a 400 `invalid_request_error`. The second is a missing header, and here the endpoints disagree. Some reject the request with the same 400 `invalid_request_error`, while the rest accept it and handle it as version `2023-06-01`. A client that leaves the header out may therefore succeed on one path and fail on the next. Sending the header every time lets one piece of code work across all endpoints.

For organizations that authenticate with keys, the Compliance API is enabled first, and then someone creates either a Compliance Access Key, which has scoped permissions, or an Admin API key. Both types can retrieve, filter, and paginate the shared Activity Feed, provided the key carries the `read:compliance_activities` scope. This request fetches the most recent event with the version set correctly:

```bash
curl --fail-with-body -sS \
  "https://api.anthropic.com/v1/compliance/activities?limit=1" \
  -H "x-api-key: $ANTHROPIC_COMPLIANCE_ACCESS_KEY" \
  -H "anthropic-version: 2026-10-21"
```